Gustavo, a consultant who moves between client repositories, wrote `webhook.ts` to push alerts into Claude Code. He wants it available in every project and is about to copy its entry, relative path included, into his personal config.

His server is a Claude Code channel, and it must be registered in the MCP config so that Claude Code knows how to start it. The path style depends on where the entry lives. A project-level `.mcp.json` in the same directory as the server uses a relative path:

```json
{
  "mcpServers": {
    "webhook": { "command": "bun", "args": ["./webhook.ts"] }
  }
}
```

User-level config in `~/.claude.json` needs the full absolute path so the server can be found from any project. Gustavo replaces `./webhook.ts` with the absolute location before saving it there. Channels are in research preview, and Team and Enterprise organizations must explicitly enable them.